A data manager's organization has its own tool for searching the trial registry, but it cannot filter by date range. She asks how a forecast run copes with that limit.

The Clinical Trial Forecast skill from Anthropic's anthropics/life-sciences repository covers the case in its registry search step. When an allowed registry connector is available, the skill tells the sub-agent doing the search to call the connector's search tool with the same filters as the query in registry/queries.json. Those are the condition or intervention, the statuses, the phases, and the date range from advanced_query. It asks for as many results as the group keeps, a number called the group's cap.

If the connector cannot apply a filter, the sub-agent is to say so in the query's note. Her connector's missing date filter would therefore be recorded there.